**A shared key in `headers` of a `managedMcpServers` entry**

The `headers` of a `managedMcpServers` entry in Claude Desktop on 3P may hold a key that all users share. On servers whose read-only tools run without a prompt (20.3155.0 or later), Claude can then read anything that key lets those tools read, and the user isn't asked. An administrator has two ways to require approval, and either should be applied before devices update. One is the value `"ask"` in the entry's `toolPolicy`. The other is `mcpPersistentAlwaysAllowEnabled` set to `false`, which adds no prompt in Auto mode or bypass permissions mode.